A news publisher summarizes wire stories with Claude Platform on AWS. To stop an analyst role from making changes, an engineer denied `aws-external-anthropic:Create*`, `Update*` and `Delete*` on top of a broad allow. During a test, the role could still add an AWS KMS key to the organization's registered keys.

The gap comes from the verbs. Customer-managed encryption key (CMEK) registrations, which record the registered KMS key ARNs, are added with `RegisterKey` and removed with `DisableKey`. Neither name begins with `Create`, `Update` or `Delete`, so those wildcards miss both, even though `DisableKey` authorizes an HTTP `DELETE` route.

Blocking every write under `/v1/organizations/external_keys` takes a deny on three actions:

```text
aws-external-anthropic:RegisterKey
aws-external-anthropic:UpdateKey
aws-external-anthropic:DisableKey
```

These actions are account-scoped, so the statement uses `Resource: "*"`.